**Q: How do I get the version history of one of our organization's Claude plugins through the API?**

Call the List Plugin Versions endpoint of the Claude Plugins API: `GET /v1/organizations/plugins/{plugin_id}/versions`. It returns the versions of that one Plugin, ordered newest first. The `plugin_id` path parameter is a string holding the Plugin's ID, which carries the prefix `plugin_`. For a Plugin whose ID is `plugin_01JyHfbRkZvD1gW7oTqXc3Ne`, the request looks like this:

```
GET https://api.anthropic.com/v1/organizations/plugins/plugin_01JyHfbRkZvD1gW7oTqXc3Ne/versions
```

The Plugins API works for Claude Enterprise organizations only. Claude Platform (Claude Console) organizations and organizations with HIPAA readiness enabled cannot use it.